**Telling why a Zoom Meeting SDK call failed on Windows**

A returned code explains the outcome of a Zoom Meeting SDK call on Windows. Success is `SDKERR_SUCCESS`. An uninitialized SDK is `SDKERR_UNINITIALIZE`, missing authentication is `SDKERR_UNAUTHENTICATION`, and missing permission is `SDKERR_NO_PERMISSION`. Problems with the call itself appear as `SDKERR_INVALID_PARAMETER`, `SDKERR_WRONG_USAGE` or, when an API is called too frequently, `SDKERR_TOO_FREQUENT_CALL`. Absent devices are `SDKERR_NO_AUDIODEVICE_ISFOUND` and `SDKERR_NO_VIDEODEVICE_ISFOUND`. The rest are `SDKERR_INTERNAL_ERROR`, `SDKERR_SERVICE_FAILED` and `SDKERR_MEMORY_FAILED` (memory allocation failed). These twelve values are the `SDKError` codes in the Zoom plugin's Windows reference in Anthropic's knowledge-work-plugins repository.